A board game publisher wants Claude to draft an entire rulebook in one reply. After the developer increased the output limit in the Go service, calls began failing immediately, and nothing seemed to reach the server. The message read:

```
streaming is required for operations that may take longer than 10 minutes
```

The error is raised by the Anthropic Go SDK before anything is sent. For a non-streaming Messages request, such as `client.Messages.New()`, the SDK looks at `MaxTokens` and estimates how long the call could run. When that estimate is above 10 minutes, it withholds the request from the Claude API and returns this error. That explains the instant failure: the trigger is the estimate made from `MaxTokens`, not a slow response. The recommended remedy for the rulebook job is to stream with `client.Messages.NewStreaming()`.